Sometimes an MCP server fails as a Claude connector and none of the documented causes explain the message, whether it is "Couldn't reach the MCP server," "Authorization with the MCP server failed," or "Unexpected error while invoking tool." In that case the server's developer takes two steps in order: work through the diagnostic checklist for connectors, then report the failure to Anthropic. The report should carry the reference ID that came with the error.